**Live** is the connector status to watch for after submitting an MCP connector's sign-in option for review in the signing in with Claude beta. The status appears in the Claude Console, under **Connectors** on the OAuth app's **Settings** tab. After it reads **Live**, the **How do you want to sign in?** dialog box reaches the connector's users within about 2 hours.